**Repeating a prompt with your current Claude Code session's setup**

To repeat a check as often as every 1 minute using the same MCP servers and permission prompts your Claude Code session already has, use the scheduling option that inherits both from the session. It executes locally, which gives it access to the files on your computer. The cost is that it depends on your machine staying on and on the session remaining open. This session-bound option is `/loop`.